The WithWings integration with the Claude Compliance API assesses whether each AI agent's actions stay aligned with the agent's original purpose. It detects drift between intent and behavior, meaning a gap between what an agent was meant to do and what it does. WithWings runs this assessment in Claude Enterprise environments, where it also discovers agents and sessions and maps their identities, permissions, and integrations.